# Code review: a shell helper for messaging Claude Code cloud sessions

A teammate submitted this Bash script for sending follow-ups to Claude Code cloud sessions. The team uses a self-hosted environment, where sessions run on the organization's own hosts through runner processes. That feature is in public beta on Team and Enterprise plans.

```bash
if [ "$ENV_KIND" != "self-hosted" ]; then
  echo "only self-hosted sessions are supported"; exit 1
fi
case "$SESSION" in
  session_*) ;;
  *) echo "need a session_ ID"; exit 1 ;;
esac
ssh "$ORIGIN_HOST" "claude -p '$MESSAGE' --cloud $SESSION"
```

**Comment 1: drop the environment check.** The follow-up command behaves the same way against Anthropic-hosted sessions, so the script rejects sessions it could have served.

**Comment 2: the ID check is too narrow.** Besides a bare `session_...` ID, `--cloud` accepts a bare `cse_...` ID and the session's claude.ai/code URL. The `case` block turns both away.

**Comment 3: the SSH hop is unnecessary.** The script assumes the message must come from the machine that started the session. The `claude` CLI can send it from any machine where you have logged in with `claude auth login`.

**Suggested version:**

```bash
claude -p "$MESSAGE" --cloud "$SESSION"
```

**Comment 4: describe the behavior in the usage text.** Each invocation posts a single message to the running session, so two messages take two calls. When the send succeeds, the output reads `Sent to cloud session.` and includes the session ID and a view link. Telling users to look for that line gives them a confirmation without any extra code.